**Why a copied MCP tool request example is incomplete**

A client developer who sends the Model Context Protocol (MCP) 2026-07-28 sample `tools/list` or `tools/call` request exactly as printed sends less than the protocol demands. Those samples were shortened for brevity, and what they drop is the metadata about the protocol version, the client and its capabilities, named `io.modelcontextprotocol/protocolVersion`, `io.modelcontextprotocol/clientInfo` and `io.modelcontextprotocol/clientCapabilities`. Real requests of every kind MUST carry the required fields of this metadata, which is called `_meta`.